Which current Claude model answers quickest and is most cost-effective? The same model leads on both counts, which is useful for a ticket router that assigns an intent such as `Order Tracking` or `Refund/Exchange` to every request customers submit. That model is Claude Haiku 5.5. A developer selects it on the Claude API by passing the model ID `claude-haiku-5-5` as the `model` value of the request.